**Worked example: an account manager returns from leave and uses the tl;dv connector**

Consider an account manager whose calls are recorded by tl;dv, the AI notetaker and meeting recorder for Google Meet, Zoom and Microsoft Teams. She has added the tl;dv connector to Claude from the Claude marketplace, where it is titled "tl;dv - AI Note Taker & Meeting Recorder: Transcripts, Summaries & Meeting Minutes" and tagged "Meeting transcripts, notes & action items in Claude". Her requests are of the kinds that the listing suggests.

Catching up comes first, so she writes, "Give me the notes from the three calls I missed while I was out." She then traces one topic through many meetings with "Find every meeting where we discussed the pricing change." A meeting with Acme is ahead, and she prepares for it by asking, "What did we promise Acme on the last two calls?"

Next she turns to single meetings. For the Northwind demo she asks for the key moments and then for a follow-up email drafted from the call. For Monday's steering committee call she wants formatted minutes. She could also request a meeting's transcript, or a summary with its action items.

Her last requests concern sales and customers. She asks which objections came up across this quarter's discovery calls, and which customers asked for SSO in the last 60 days. For the Contoso deal she requests a summary of every call from first touch to now. She finishes by asking Claude to pull the themes from this month's customer interviews.